Wen is a product manager for a language-learning app. A new lesson screen is ready, and she wants only the beta testers to see it this week. She asks a developer whether their AI agent has tools for that kind of selective switch-on.

The team keeps its feature flags, the switches that turn features on or off, in CloudBees Unify. The CloudBees Unify MCP Server, a connector on the Claude marketplace, lets an agent manage those flags and their targeting. Its listed feature flag tools include these five:

```
flag_approval_requests_list
flag_configuration_get
flag_configuration_conditions_set
flag_serve_to_target_group
flag_target_groups_add
```

Two names bear on Wen's plan: `flag_target_groups_add` and `flag_serve_to_target_group` both refer to target groups. The remaining three are named for getting a flag's configuration, setting the configuration's conditions, and listing approval requests.